An empty entry in the `api_key_ids[]` filter stands for usage with no API key in Claude's Usage and Cost Analytics API, which is in beta. It is written `api_key_ids[]=`. Because the values of one filter combine with OR, it can sit beside real key IDs:

```text
api_key_ids[]=apikey_01Rj2N8SVvo6BePZj99NhmiT&api_key_ids[]=
```

This query string matches requests that the named key authenticated, plus requests whose `api_key_id` is `null`.